Programmatic access and manual provisioning are the two authentication paths in Anthropic's Helm chart for MCP tunnels, a Claude Platform feature in research preview. They determine how the chart deals with the Tunnels API. Programmatic access is the recommended one: the chart's setup component authenticates through Workload Identity Federation, which requires a federation rule scoped to `workspace:manage_tunnels`. Manual provisioning skips programmatic access, leaving the operator to obtain the credentials and supply them to the cluster.